**Q: New to building Claude Code channels. What actually happens between Claude wanting to run a command and me tapping out "yes" in my chat app?**

Permission relay on a Claude Code channel (an MCP server that connects a session to something like a chat platform, currently in research preview) runs as a four-step loop:

1. Claude Code generates a short request ID and notifies your channel server.
2. Your server forwards the prompt and the ID to the chat app.
3. You reply with a yes or no plus that ID.
4. Your server's inbound handler parses the reply into a verdict for Claude Code.

Claude Code applies the verdict only if its ID matches an open request, so the ID has to survive the whole round trip. Team and Enterprise organizations must enable channels explicitly first.